**Estimating advisor input before sending a request**

A rough figure for how many input tokens an advisor model will read takes a separate count. Submit the same messages with the advisor's model name in `model`, using `client.beta.messages.count_tokens()` in Python, `client.beta.messages.countTokens()` in TypeScript, `ant beta:messages count-tokens` on the command line, or `POST /v1/messages/count_tokens` directly. The extra step is needed because counting a request that carries Claude's advisor tool, the beta feature through which an executor model consults a higher-intelligence model, yields the executor's first-iteration input tokens and nothing else.